**Q: How do I search Drive for everything inside one folder? I'd also like to filter on custom properties and skip trashed files.**

Each of those filters uses a different operator in the `q` search param of the Google Drive API v3, according to the google-drive-api skill in the claude-tag-plugins repository. `parents`, `owners`, `writers` and `readers` use `in`, with the value written first. `properties` and `appProperties` use `has`. The terms `trashed`, `starred`, `sharedWithMe`, `visibility` and `shortcutDetails.targetId` use `=` or `!=`.

```
'FOLDER_ID' in parents
properties has { key='x' and value='y' }
trashed = false
visibility = 'anyoneWithLink'
```

Combine the first three lines with `and` to get untrashed files in that folder that carry the property.